For weeks, Owen has pasted workout logs into a chat window and copied the feedback into his climbing-gym app by hand. He wants his TypeScript code to ask the question itself.

The Anthropic TypeScript SDK sends that request to the Claude Messages API. Owen imports `Anthropic` as the default export of `@anthropic-ai/sdk`, builds a client with `new Anthropic()`, and awaits `client.messages.create` with an object holding `model`, `max_tokens` and `messages`:

```typescript
import Anthropic from "@anthropic-ai/sdk";

const client = new Anthropic();

const message = await client.messages.create({
  model: "claude-opus-5-6",
  max_tokens: 1000,
  messages: [
    { role: "user", content: "Suggest a warm-up for a beginner boulderer." }
  ]
});
```

Each message pairs a `role` with `content`. No key appears in the code: the SDK reads `ANTHROPIC_API_KEY` automatically, and it uses an `ant auth login` sign-in if that variable isn't set.